Claude's Text Editor Tool covers five kinds of file work. It lets Claude view the contents of a file or a directory, view a specific range of lines within a file, replace text in a file, create a new file, and insert text at a specific line number. Claude issues these as tool use requests, and the developer's own code performs them, since only the tool's JSON schema is built into the model.